A stall in eval hill-climbing, the practice of improving a Claude-powered app round by round against a fixed eval, has a specific sign: two or three consecutive rounds in which the test score hasn't cleared the noise band, despite changes that should have helped. The test score is measured on cases other than the train cases read while iterating. The response to a stall is to stop iterating content and spend one round categorizing the remaining failures by root cause.